Asking Claude for "a signups chart" describes an output but leaves out the question behind it. A request like "How do this month's signups by channel compare with last month's?" states what the person is trying to learn and produces a better result. Naming the table or app that holds the data, when there is a specific one, also helps. These two habits improve what Claude Data builds from a connected warehouse or app.